About 530,000 contracts reviewed and more than 700,000 chat messages from practicing lawyers: these are the monthly volumes that Anthropic's case study gives for one legal AI product. The contract figure covers work done by review agents powered by Claude, and the chat messages come on top of those reviews. Both numbers describe Spellbook, whose agents draft and review contracts inside Microsoft Word.